**Q: I run operations at a mid-sized fund and I'm reading Anthropic's guide "The AI Investment Firm." Is there one starting point for Claude that every investment firm is supposed to use?**

No. The guide's page "Key implementations by strategy" says that where a firm should start with Claude depends on where its people spend their hours. It adds that each kind of firm has processes the others don't, so it lists a starting point and distinctive processes for each strategy separately. The guide's team pages work differently: they apply to every kind of firm. A fund therefore reads the strategy page for what is specific to its kind of business, and the team pages for guidance that holds whatever the strategy.